**"Terminal host process died" in Claude Code**

This error concerns the host process that runs a background session's terminal. Claude Code runs one such process per background session, under the background service. The message means that the host process died while the service still held its connection, which left the session unreachable. The session's conversation remains saved.